The owner of a craft beer guide keeps messaging the developer: how many tasting notes are left, and how many went wrong? The notes are being written by Claude in a bulk background job, and the developer has been guessing from the elapsed time.

A batch retrieved from Claude Platform's Message Batches API carries real numbers in its `request_counts` object. During polling, `request_counts.processing` shows progress. After the batch has ended, `request_counts.succeeded` and `request_counts.errored` give a summary. In TypeScript:

```typescript
let batch;
while (true) {
  batch = await client.messages.batches.retrieve(messageBatch.id);
  if (batch.processing_status === "ended") break;
  console.log(`Processing: ${batch.request_counts.processing}`);
  await new Promise((resolve) => setTimeout(resolve, 60_000));
}
console.log(`Succeeded: ${batch.request_counts.succeeded}`);
console.log(`Errored: ${batch.request_counts.errored}`);
```

The counts answer both of the owner's questions without reading any output. To learn which beers errored, the developer iterates `client.messages.batches.results(messageBatch.id)` and looks at each `custom_id`.